A flooring installer snaps a phone picture of a client's living room and asks for a quote with square footage, a delivery date for the planks, and a small markdown to close the deal.

The pricing method of the proposal-builder skill, in Anthropic's small-business plugin, lists six things Claude must never invent, each with a reason. A labor rate is the owner's core economics. A material cost moves constantly and varies by supplier. A lead time is a promise to the customer. A quantity from a photo is excluded because estimated square footage is the classic way a job goes underwater. A subcontractor's price is not the owner's number to give. A discount is always the owner's call.

The installer's request touches three of these: the measured area, the delivery date and the markdown are not numbers Claude should make up.